An engineer at a university lab inherits an old simulation program with no automated tests and assumes this rules out moving it to another language. Anthropic's July 2026 guide to code migrations with Claude Code says a missing test suite doesn't block the behavior-matching step, the last of six, in which the old and new programs are compared. Its advice is, "If you can't inherit a referee, have Claude build one." A referee here means a script that judges results mechanically, such as a diff or a test suite. The reasoning is that the original codebase is the ground truth either way. In Mike Krieger's Python-to-TypeScript migration, for example, the referee was a small script that ran 7 real-world scenarios against both codebases so that the results could be diffed.